A bookkeeper closing the month for a neighborhood bakery wants one page listing each closing step and how many are finished. Her worry is a tally at the top that says one number while the ticked boxes below add up to another.

Anthropic's small-business plugin has a component for this. Its shared style file, `small-business/shared/artifact-style.md` in the knowledge-work-plugins repository, sets the look of the HTML pages (artifacts) that the plugin's skills produce. One of its components is the "checklist with progress," intended for a close process or an onboarding step list.

The progress line, such as "3 of 9 done," has one rule: the count derives from the items and is never hand-typed. The style file gives the reason directly, "so it can't drift out of sync." For the bookkeeper, the tally reflects whichever steps, such as "Bank feed reconciled," are marked complete.